**`vcs.detect`, `vcs.diff` and the `diff` mod**

Claude Code's `diff` mod can read a version control system other than git. This happens when a mod's `vcs.detect` hook names the system and a `vcs.diff` hook answers for it. The pane takes its rows from a stat-only answer and its hunks by path. With no hook's answer it looks for git. While the pane shows, it polls the copy's `revision` every 30 seconds and after each turn. An `unknown` appears as `Diff unavailable` with its reason, and invisible characters are dropped from an answer's names, label and reason.